Every morning, a pharmacology student named Yuki opens separate browser tabs for published papers, preprints, compound data, and trial listings, then pastes snippets into Claude by hand.

Claude Science, a set of research plugins and interactive viewers in Claude, has a plugin set that suits this work: **Claude Science: Life sciences**. It holds plugins for genetics, proteins, drug research, and other life sciences fields. It also connects Claude to research databases, including PubMed, bioRxiv, ChEMBL, and Clinical Trials.

The Life sciences set doesn't work alone. Using it requires **Claude Science: Research and analysis**, the set with the general **Claude Science** plugin for any field of research. When Yuki chooses what to add at claude.ai/science on her computer, she adds both sets.